A team running a language-tutoring chatbot logs only `input_tokens` from each Claude API response. After turning on prompt caching, they send a test lesson request twice and cannot tell what was written to the cache or what was read from it.

Their test script needs the full output of a cache probe, which is a scratch script that sends one representative request twice, byte-identical. A probe prints all four usage meters, and it prints them for both requests:

- `input_tokens`: regular input
- `cache_creation_input_tokens`: input written to the cache
- `cache_read_input_tokens`: input read from the cache
- `output_tokens`: what the model generated

That makes eight numbers, four for each call. With both sets side by side, the team can see how the lesson prompt was counted on the first call and how much of it the second call read from the cache. The second call's `cache_read_input_tokens` decides whether the probe passes.